**Q: My understanding is that a heavy Claude Science user burns through usage about as fast as a heavy Claude Code user. Fair?**

That matches Anthropic's guidance. Claude Science is token-intensive: scientists routinely run several long agentic analyses in parallel, and heavy users consume at a rate comparable to heavy Claude Code use.

This matters for planning because Claude Science draws down from the usage limits of the user's existing Claude plan. Anthropic tells organizations to plan usage limits accordingly and to expect heavy individual users to need Max- or Ultra-tier limits. Each user can monitor consumption from inside the application under Settings → Usage.